`validate-commit.sh`, the `Stop` hook script of the example `code-quality` Claude Code plugin, begins with `set -e` and then tests whether the repository has any uncommitted changes. The test is `[[ -z $(git status -s) ]]`, which is true when `git status -s` prints nothing. In that case the script prints a JSON object with a `systemMessage` field and exits 0. The example belongs to the plugin-structure skill in Anthropic's plugin-dev plugin.

```bash
set -e

# Check if there are any uncommitted changes
if [[ -z $(git status -s) ]]; then
  echo '{"systemMessage": "No changes to validate. Task complete."}'
  exit 0
fi
```